**Where did the request limit header go?**

*I read `x-ratelimit-limit-requests` to size my client-side throttle. With the OpenAI SDK pointed at the Claude API, it's missing from every response.*

Look for `x-ratelimit-requests` instead. The Claude API's OpenAI SDK compatibility layer, which lets an official OpenAI SDK send requests to Claude models, does not return `x-ratelimit-limit-requests`. The request limit arrives under the shorter name, without the second `limit`. Update the header name your throttle reads for Claude responses. The limits themselves follow Anthropic's standard limits for the `/v1/messages` endpoint.